**I've got a basic ticket classifier running on Claude, but I'd love more sample code and some help working out how to test it properly. Where should I look?**

Anthropic's classification recipe covers both needs. It offers more example code and detailed guidance on evals, meaning evaluations of how well your classifier performs, and you can find it at https://platform.claude.com/cookbook/capabilities-classification-guide. The recipe also describes in detail a technique for highly variable support tickets: using a vector database to run similarity searches over a dataset of examples and retrieve the most relevant ones for a given query. That approach has been shown to improve performance from 71 percent accuracy to 93 percent accuracy.